"Judgement, not flags" is the heading under which the graphing skill sets out its chart rules. The skill belongs to the claude-tag-data-viz plugin in the GitHub repository anthropics/claude-tag-plugins. It introduces the rules with two sentences: "These are the defaults of good charts. Deviate when the data argues for it." The list covers label rotation, bar width, value labels, ranking, titles, legends and annotations, and Claude applies each item as a starting point rather than as a fixed setting.